**What a sample fact-checking workflow costs to run**

Roughly $2 to $4 in API usage covers one complete pass through a worked example in which many subagents check a fictional draft investor update using `claude-sonnet-5-5`. The bill rises when a stage fails and the run has to retry, and the workflow run prints its cost on finishing. The example is the Claude Cookbook notebook on Claude Code dynamic workflows, dated July 22, 2026, which triggers the workflow from the Python Claude Agent SDK.